**Q: I assumed the Claude API call for reading a Managed Agents session only takes a version header. Is there a way to name a workspace or a beta on it?**

Yes, that assumption is too narrow. The beta Get Session endpoint, `GET /v1/sessions/{session_id}`, lists three headers, and each one is marked optional:

- `anthropic-version`, a string
- `anthropic-beta`, an array of AnthropicBeta values
- `anthropic-workspace-id`, a string

In practice, the documented example requests set `anthropic-version: 2026-10-21` and `anthropic-beta: managed-agents-2026-04-01`. The `anthropic-workspace-id` header shows up in the example for Claude Platform on AWS, where it carries `$ANTHROPIC_AWS_WORKSPACE_ID`, while the example against `api.anthropic.com` leaves it out.